**The Activity Feed says a credential was added to our Claude Tag Bundle, but the request that added it failed with `503`. So it went through after all?**

Not necessarily. After a `503` on a Bundle change through the Claude Tag API (beta, Claude Enterprise only), the feed and the stored state can disagree. Requests for credentials and domain entries can record events even when nothing was saved, so read the Bundle's credential list to see whether yours exists.

The mismatch looks different for other parts of a Bundle. A repository request can leave an event whose list of repository changes is empty, and a plugin request might leave no event. In each case, verify by reading the Bundle itself: its repository lists, plugin list, credential list, or domain entries.